**Q: During our OneLogin email mix-up, several colleagues accidentally made free personal Claude accounts. How do we get rid of them and stop it happening again?**

Removal goes through Anthropic Support, so contact them about the stray free accounts. Such accounts can appear when organization creation is unrestricted: the single sign-on email matches no provisioned seat, and the person ends up with a free personal account outside the organization. For prevention, turn on "Restrict organization creation" in your organization's Identity and access settings. With that enabled, an unmatched person sees "Account creation is blocked" and is stopped. The mismatch scenario concerns Enterprise plans and Console organizations using SCIM provisioning.